Research, Claude's feature for in-depth searching, launched on April 15, 2025 in early beta. At that time it was available on the Max, Team and Enterprise plans in three countries: the United States, Japan and Brazil. Users turned it on by toggling the Research setting in chat. An editor's note on Anthropic's announcement says that its mentions of Max from before October 30, 2026 include what are now the Max and Ultra plans.